A portfolio company summary counts as board-ready when it has three qualities: it is concise, it is factual and it carries no fluff. Claude is asked to meet that standard when reporting on a company's performance against plan, and the requirement is one of the important notes in portfolio-monitoring, a skill in the GitHub repository anthropics/financial-services.